Two pieces of backend already exist at a catering company: an AWS Lambda function that prices menus and a home-built MCP server that tracks van availability. The developer wants an event-planning agent to call both.

Claude Managed Agents on Amazon Bedrock (beta) gives agents their MCP tools through an Amazon Bedrock AgentCore Gateway. Whatever is put behind that gateway is called a target, and both a Lambda function and your own MCP server qualify. Each target's name becomes the prefix of its tool names, in the form `<target>___<tool>` with three underscores.

If the caterer names the targets `menus` and `vans`, tools called `quote_menu` and `check_van` appear as:

```
menus___quote_menu
vans___check_van
```

These full names, as shown in the gateway's tool list, are the ones that per-tool entries in the MCP toolset's `configs` (C#, Go: `Configs`) must use.